`terminationGracePeriodSeconds` is 30 in the example Kubernetes Deployment for Claude Code's self-hosted Agent Proxy. If the proxy's pod uses a request hook, add 15 seconds to the hook's timeout and compare the total with 30. When the total is larger, raise the field to that total; otherwise 30 stays. A hook with a 25-second timeout, for example, gives 40 seconds:

```yaml
terminationGracePeriodSeconds: 40
```